**The long handbook shows up blank in the preview pane**

Ingrid built a preview pane for documents that her TypeScript Agent SDK agent opens from a project. Short notes display correctly. The company's lengthy style handbook renders as an empty box, though nothing failed.

Her code reads only `content`, and the `Projects` tool's `project_read` method fills that field just for small text docs, which it returns inline. A larger doc is written to disk instead, and the result gives its location in `local_file`. Both fields are optional in `ProjectsOutput`, so a reader has to cover the two cases:

```typescript
import { readFile } from "node:fs/promises";

async function text(out: ProjectsOutput) {
  if (out.method !== "project_read") return;
  if (out.content !== undefined) return out.content;
  if (out.local_file) return readFile(out.local_file, "utf8");
}
```

With the second branch in place, the pane loads the handbook from the path that `project_read` reported.